An engineering lead at a retail chain has three kinds of need on her team. One developer lives at the command line, most work inside a code editor, and the operations engineer wants some jobs to run automatically with nobody at the keyboard. She is choosing an AI tool for modernizing old code and does not want to serve only one group.

Anthropic's Code Modernization Playbook says enterprise development teams require flexibility in deployment options. According to the playbook, agentic coding tools must operate effectively in terminals, integrate with IDEs (integrated development environments), or run as headless CLI (command-line interface) tools for automation scenarios. Those three modes match her team: the terminal for the first developer, IDE integration for the majority, and headless CLI operation for the automated jobs.